**`client.beta.agents.create` with a `multiagent` argument**

`client.beta.agents.create` in the Python SDK saves an agent for Claude Managed Agents (beta), and its `multiagent` argument lets that agent delegate. Here a lead on `claude-opus-5-6` lists an existing researcher by ID:

```python
lead_agent = client.beta.agents.create(
    name="lead",
    model="claude-opus-5-6",
    tools=[{"type": "agent_toolset_20260401"}],
    multiagent={
        "type": "multiagent_20261001",
        "subagents": {
            "type": "enabled",
            "predefined_agents": [{"type": "agent", "id": research_agent.id}],
        },
    },
)
```

The researcher keeps its own configuration, so it can run another model, for example `claude-haiku-5-5`. On Amazon Bedrock, `multiagent` accepts only the `coordinator` type, and `multiagent_20261001` isn't offered.